**Lab exercise: put four federation calls in order**

Workload identity federation (WIF) maps tokens from an outside issuer to a service account in an Anthropic organization. This exercise uses the Admin API in Python (`client.beta.organization`).

**Task.** Four calls are needed: (A) create the federation rule, (B) create the service account, (C) add the service account to the workspace, (D) register GitHub Actions as an issuer. Choose a credential and a valid order.

**Credential.** Put an `org:admin` OAuth token in `ANTHROPIC_AUTH_TOKEN`. Service accounts, federation issuers and federation rules all reject API keys.

**Order.** The rule refers to `sa.id` and `issuer.id`, so B and D precede A. C also needs `sa.id`.

```python
# B
sa = client.beta.organization.service_accounts.create(name="inference-worker", organization_role="developer")
# D
issuer = client.beta.organization.federation.issuers.create(
    name="github-actions",
    issuer_url="https://token.actions.githubusercontent.com",
    jwks={"type": "discovery"},
)
# A
client.beta.organization.federation.rules.create(
    name="gha-deploy",
    issuer_id=issuer.id,
    match={"audience": "https://api.anthropic.com",
           "claims": {"repository_id": "<repo-id>", "repository_owner_id": "<owner-id>",
                      "ref": "refs/heads/main", "event_name": "push"}},
    target={"type": "service_account", "service_account_id": sa.id},
    workspace_id="wrkspc_...",
    oauth_scope="workspace:developer",
    token_lifetime_seconds=600,
)
# C
client.beta.organization.service_accounts.workspaces.add(
    sa.id, workspace_id="wrkspc_...", workspace_role="workspace_developer"
)
```

**Why C exists.** Naming a workspace in the rule is not enough. Token exchange works only when the service account is in that workspace, so both calls carry the same `wrkspc_...` ID.

**Follow-up question.** When is C left out? When the rule points at the Default Workspace, because the service account is already in it.

Before using this rule, protect the main branch, since any job started by a push to main matches.